A network engineer at a museum is drawing the data-flow diagram for an assistant that searches the private collections catalog. She notices a third-party network in the path and wants to label what it sees.

The path is an MCP tunnel on Claude Platform (research preview), which reaches private Model Context Protocol (MCP) servers. Cloudflare supplies the outbound transport through cloudflared, its open-source connector running in your network. MCP request and response payloads are unreadable to Cloudflare. It does receive four kinds of connection metadata:

- the egress IP address of the host that runs cloudflared
- a cloudflared host fingerprint
- connection timing and byte-volume
- the `*.tunnel.anthropic.com` subdomain assigned to your tunnel

Catalog queries and results therefore stay hidden, while traffic timing and volume are visible. For the research preview Cloudflare is a subprocessor, and Anthropic's agreement with Cloudflare restricts how it may use this telemetry.